Prompts, tool calls, and document references are the three things an organization can send to its own OpenTelemetry collector from Claude's add-ins for Microsoft apps. The condition Anthropic attaches is the plan: this streaming is offered on Enterprise. The add-ins in question are Claude for Excel, Claude for PowerPoint, Claude for Word, and Claude for Outlook.